**Tutorial: asking Claude about a screenshot, then digging deeper, in Rust**

A developer has `dashboard.png` on disk and a design brief already uploaded as `file_abc123`. The aim is a short assessment followed by a longer one, using the beta Anthropic Rust SDK with `Model::ClaudeOpus5_6`.

**1. Load the image.** Reading the file yields bytes, which `ImageBlockParam::from_bytes` accepts together with a media type.

**2. Put everything in one user message.** The array given to `MessageParam::user` may hold images, a document and a written question at once. Append `.into()` to each `ImageBlockParam` and `DocumentBlockParam`, and leave `ContentBlockParam::text(...)` as written.

```rust
let shot = tokio::fs::read("dashboard.png").await?;
let question = MessageParam::user([
    ImageBlockParam::from_bytes(shot, Base64ImageSourceMediaType::Png).into(),
    DocumentBlockParam::from_file_id("file_abc123").into(),
    ContentBlockParam::text("Does the screenshot follow the brief?"),
]);
```

**3. Shape the request.** Three builder methods set the system prompt, turn on adaptive thinking and select high effort.

```rust
let params = MessageCreateParams::builder()
    .model(Model::ClaudeOpus5_6)
    .max_tokens(1024)
    .messages([question])
    .system("Be brief.")
    .thinking(ThinkingConfigAdaptive::new())
    .output_config(OutputConfig::new().effort(EffortLevel::High))
    .build();
```

**4. Send, extend, send again.** A conversation continues when the previous reply and the new user message are both added to the parameters, in that order.

```rust
let reply = client.messages().create(&params).await?;
println!("{}", reply.text());
let params = params
    .add_message(reply)
    .add_message(MessageParam::user("Tell me more."));
let reply = client.messages().create(&params).await?;
println!("{}", reply.text());
```

Both calls pass `&params` by reference. The second request is built from the first, so it includes the original message with the screenshot and the brief, Claude's first answer and the follow-up.